**Limiting an agent to its project's configuration**

An agent built with the Claude Agent SDK for Python can read configuration from the filesystem, such as slash commands, a CLAUDE.md instruction file, subagents and hooks. Developers should decide deliberately which of these settings are loaded and state the choice in code. To load nothing beyond the current project's `.claude/` directory, pass a list containing only `"project"` to the `setting_sources` option of `ClaudeAgentOptions`:

```python
ClaudeAgentOptions(cwd="chief_of_staff_agent", setting_sources=["project"])
```